To keep requests small, a code-review bot drops the oldest exchanges from each thread and tidies the assistant's earlier replies before resending them. Its prompt cache reads are poor even though the model, system prompt and tools never change.

With cache diagnostics enabled on the Claude API, such turns return a `cache_miss_reason` of type `messages_changed`. Model, system and tools all match the previous request, but an earlier entry in `messages` was altered, reordered or removed instead of the list only growing. Truncated or edited history is a typical cause. Another is assistant turns or `tool_result` blocks (the outputs returned from tool calls) being re-serialized differently on resend.

The bot should treat history as append-only and echo assistant `content` and tool results back verbatim. In the Python SDK, the reply goes back untouched:

```python
messages.append({"role": "assistant", "content": response.content})
```